**What does the user actually see when hookify's sensitive-files example triggers?**

A message headed "Sensitive file detected" appears. It belongs to `warn-sensitive-files`, an example rule in the hookify plugin from Anthropic's anthropics/claude-plugins-official repository, and it is written in markdown in the rule file:

```markdown
🔐 **Sensitive file detected**

You're editing a file that may contain sensitive data:
- Ensure credentials are not hardcoded
- Use environment variables for secrets
- Verify this file is in .gitignore
- Consider using a secrets manager
```

The four bullets advise keeping credentials out of the code, putting secrets in environment variables, confirming that .gitignore lists the file, and considering a secrets manager.